**I figured Swahili and Yoruba would score about the same with Claude. True?**

That depends on the model. These zero-shot scores on Global-MMLU, a multilingual extension of the MMLU test set, use adaptive thinking at `max` effort and are relative to each model's own English score:

| Language | Claude Fable 5.2 | Claude Opus 5.6 | Claude Sonnet 5.6 | Claude Haiku 5.5 |
| --- | --- | --- | --- | --- |
| Swahili | 99.2% | 98.4% | 97.7% | 94.0% |
| Yoruba | 98.5% | 97.2% | 95.0% | 87.0% |

Yoruba is the lowest of the published languages for all four models. The gap is 0.7 points on Fable 5.2, within the noise margin of about 1 point, but 7 points on Haiku 5.5. Use the figures to compare languages within a model, not to rank models.